The `ant` CLI is a command-line client for the Claude API that Anthropic launched on April 8, 2026. It offers three things. The first is faster interaction with the Claude API. The second is native integration with Claude Code. The third is versioning of API resources in YAML files, which lets a developer describe those resources in files and keep versions of them.